**Q: What are the limits on a single `AskUserQuestion` call in the eval-building interview? How many questions, how many choices?**

`AskUserQuestion` is the tool that `/claude-api build-eval`, a command of the `claude-api` skill, uses to put decisions to the user as multiple-choice questions. One call can batch up to four related questions, and each question gets two to four concrete options.

For example, grader type, input source, the meaning of "good" and the guardrails that matter could all go out together in one call, each with its recommended option first and labelled "(Recommended)". There is no need to spend one of the options on "Other". The tool appends a free-text option automatically, so a user whose answer isn't among the listed choices can still type it in.